At a 50-person startup, a solo GC (general counsel) handles M&A, the cap table and board secretary duties, whereas a Fortune 500 corporate counsel might be responsible for nothing beyond §16 filings and the disclosure committee process. That contrast illustrates the claim that corporate counsel roles vary more than almost any other in-house function. Both the claim and the examples come from the cold-start-interview skill in Anthropic's claude-for-legal corporate-legal plugin, which uses them to explain why its setup interview is divided into modules.